HIPAA readiness on the Claude API covers only features that are HIPAA eligible. A non-eligible feature remains outside HIPAA readiness even if the request succeeds, so protected health information (PHI) must not be sent through it. Some such requests return a `400` error. Others are accepted: requests that include the browser use tool, which is not covered, are not blocked.